**How closely do the clocks have to agree?**

*And anything about Keycloak's address I should check? We're preparing for grants from self-hosted Claude Managed Agents.*

Keycloak's clock and the clocks on the deployment's servers must differ by less than 30 seconds. Remember that number for troubleshooting: when a call that ought to succeed shows an `answer` of `invalid_client` or `invalid_grant` in the session's deployment log, the clocks can be the cause.

As for the address, Keycloak must be at an `https` URL with no redirect. Two items describing the deployment belong on your desk before you start, its issuer URL and its key set file. Collect the MCP server's exact URL and scope names too.